**Questions about redeploying a webhook-triggered worker while a session is running**

These answers describe Anthropic's sample Python handler for Claude Managed Agents self-hosted workers (beta), served by uvicorn. The relevant code:

```python
inflight: set[asyncio.Task[None]] = set()


async def shutdown() -> None:
    for task in inflight:
        task.cancel()
    await asyncio.gather(*inflight, return_exceptions=True)
```

Inside the request handler, where `run_queued_work()` claims and runs queued work items:

```python
task = asyncio.create_task(run_queued_work())
inflight.add(task)
task.add_done_callback(inflight.discard)
try:
    await asyncio.shield(task)
except asyncio.CancelledError:
    return {"status": "shutting down"}, 503
```

**Why cancel tasks when the process is about to exit anyway?**
Cancellation gives an in-flight work item the chance to upload memory files that changed and to remove its store directories. The `asyncio.gather(*inflight, return_exceptions=True)` line holds the process until that cleanup is over.

**What calls `shutdown()`?**
Your host does, once you connect it. Await it from a shutdown hook such as an ASGI lifespan shutdown. In FastAPI that means the part of the lifespan after `yield`, and uvicorn runs it on SIGTERM.

**SIGTERM was sent, so why hasn't the hook run?**
uvicorn allows open requests to finish first, and a webhook request that is awaiting its task is still open. Set `--timeout-graceful-shutdown` so the wait has a bound.

**Does a timed-out webhook delivery stop the session's work?**
No. The work lives in its own task, and `asyncio.shield(task)` keeps a dropped or timed-out delivery from cancelling it. That job is reserved for `shutdown()`.

**How does `shutdown()` find work whose request has gone away?**
Each task is added to the `inflight` set when it is created and discarded when it is done, so the set lists whatever is still running.

**What response goes out on cancellation?**
The handler catches `asyncio.CancelledError` and answers 503 with `{"status": "shutting down"}`.